Success rate is the only metric on the dashboard of an interior-design advisor, and it shows identical numbers whether a chat moves from Claude Opus 5 to Claude Fable 5.1 or the other way. The team concludes that direction makes no difference.

Status codes cannot show the difference. As of 2026-09-03, a mid-conversation model switch on the Claude API succeeds in every direction. What varies is whether earlier reasoning, held in replayed `thinking` blocks, gets used:

- **Upgrade to Claude Fable 5.1:** Claude Opus 5's blocks are kept, fed to the model and counted in input tokens.
- **Downgrade to Claude Opus 5:** Claude Fable 5.1's blocks are left out of that call and not billed.
- **Return to Claude Fable 5.1:** every block is read again, provided the client kept the history intact.

With the beta header on, counting `thinking_dropped` reports gives the dashboard the missing metric.